**My coordinator lists four agents and just one has a new version. How much of the list goes in the update?**

All four entries go in. In Claude Managed Agents on Amazon Bedrock (beta), where `coordinator` is the only multiagent type available, an update to a coordinator replaces its agent list. The list you send becomes the list it has.

So when one listed agent gets a new version, for example after you switch its tools to `{"type": "always_ask"}`, send the coordinator's whole list with that agent's entry naming the new version. Keep the `version` (C#, Go: `Version`) on the other three entries, because an entry without one moves to that agent's latest version. Until this update is made, the agent's change doesn't reach the coordinator's new sessions.